`URLPDFSourceParam` and `PlainTextSourceParam` are two document source types in the Anthropic Go SDK, alongside `Base64PDFSourceParam` for base64-encoded PDFs. The first points the Claude API at a PDF through its `URL` field. The second carries plain text in its `Data` field. Each is passed to the same helper, `anthropic.NewDocumentBlock`:

```go
pdf := anthropic.NewDocumentBlock(anthropic.URLPDFSourceParam{URL: "https://..."})
txt := anthropic.NewDocumentBlock(anthropic.PlainTextSourceParam{Data: "..."})
```